A tech lead has many Claude Code sessions listed in the agents view, some tucked inside collapsed sections. She remembers that one of them dealt with billing but cannot spot it by scrolling.

Claude Code 2.1.287 added an `n:<text>` filter to the agents view for this kind of search. It matches both session names and tasks, so she types:

```
n:billing
```

The same release made a filter show matches inside collapsed sections, so a session in a folded group still turns up. In 2.1.287, pressing Enter opens the first match. The next version, 2.1.288, changed that last detail: with the `n:` filter, Enter opens the session whose name matches best instead of the top row.